**How do I install the Claude Security plugin so it's available in every project?**

In a terminal, start Claude Code by running `claude`. Then enter this at the Claude Code prompt to install the plugin from the official Anthropic marketplace:

```text
/plugin install claude-security@claude-plugins-official
```

A panel opens. Select **Install for you (user scope)**, which makes the plugin available in all your projects. The message `Plugin is now active.` means that it is ready to scan.

The terminal is not the only route. The Claude Security plugin can also be installed in the VS Code extension or the desktop app.